`client.beta.sessions.create` is the Python SDK method that starts a session in Claude Managed Agents (beta). When the agent uses Model Context Protocol (MCP) servers that need credentials, the call takes a `vault_ids` list alongside the agent ID and the environment ID. A vault is a preregistered collection of credentials. In this code, `agent`, `environment` and `vault` are objects created earlier:

```python
session = client.beta.sessions.create(
    agent=agent.id,
    environment_id=environment.id,
    vault_ids=[vault.id],
)
```